**How a Claude Enterprise bill is built**

An organization on the Claude Enterprise plan pays Anthropic for two separate things. The first is a fixed seat fee, which buys access to the platform. The second is usage, which is added on top and varies with how much the team actually consumes. Anthropic may change prices and plans at its discretion.

*The seat fee.* Usage-based Enterprise plans come in a self-serve form and a sales-assisted form, and seat pricing is identical for both: the price is set per user per month, and it is billed annually. A seat lets one person use Claude on web, desktop and mobile, along with Claude Code and Cowork. It contains no usage at all, so an organization that has paid for its seats has not yet paid for any tokens.

*The usage charge.* Each token the team consumes is billed separately at standard API rates. Those rates differ by model, and the API pricing page lists the current figures. One setting changes the rate. When an organization turns on US-only inference, usage of Claude Opus 4.6, Claude Sonnet 4.6 and later models costs 1.1x the standard API rates. The multiplier applies to self-serve and sales-assisted plans alike.

*Which organizations this describes.* This model uses the single Enterprise seat, and every new Enterprise plan is billed this way. Two older arrangements still exist for some customers: Chat-only seats, and seat-based plans with Standard and Premium seats. Neither can be chosen for a new contract, and both legacy plan types are moving to the single Enterprise seat at their next renewal.